**Q: When my Agent Skill's PDF validator hits a bad field, it prints "failed" and exits. Claude can work out the rest, can't it?**

That design hands the problem to Claude, which is what a Skill's bundled scripts should avoid. Three code-and-scripts checks to run before sharing are relevant here:

1. Scripts solve problems rather than defer to Claude.
2. Error handling is explicit and helpful.
3. Scripts have clear documentation.

A bare "failed" misses the second check. A validation script should be verbose and specific, with a message along these lines:

```
Field 'signature_date' not found. Available fields: customer_name, order_total, signature_date_signed
```

That output names the missing field and lists the valid options, which helps Claude fix the issue. Document the script clearly as well before you hand the Skill over.